An incident-response assistant built on Claude Opus 5.6 pulls logs and metrics through tools. When the on-call shift changes, the application adds the outgoing engineer's handoff note right after the latest tool results. The developer notices that Claude sometimes carries on as if the note were not there.

This matches a known behavior on the Claude API: Claude Opus 5.6 might ignore a decision or handoff note that follows tool results when nothing introduces it. The remedy is to start the note with a line that says what it is. For example, the text could read:

```text
Handoff note from the outgoing on-call engineer:
The rollback is approved. Leave the database untouched.
```

The same treatment applies to a decision placed after tool results on Claude Opus 5.6, such as a lead engineer's choice between two proposed fixes. The introducing line comes first, then the decision.